An infrastructure developer at a school-scheduling vendor scripts every cloud change and would rather not click through a web interface to link a Google Cloud Storage bucket to Claude.

Customer-owned storage in Enterprise Frontier Safeguards (EFS, in beta on Claude Platform) keeps a workspace's Sealed Safety Data in a bucket in your own cloud account, and it offers two routes for Google Cloud Storage. In the Claude Console route, you create the bucket with Terraform and connect it in the Console. In the Admin API route, you register the bucket with the Admin API, create it with a Terraform file from the Claude Console, and then activate it with the Admin API. The second route suits this developer, though one Console visit remains, because the Terraform file comes from there. An Organization Admin gets that file.